**Q: I want to limit a workflow-enabled Claude Managed Agents session to ten dollars. Is `"amount": 10` correct?**

That's off in both type and unit. The amount is a string, and it counts cents, so ten dollars is `"1000"`, just as `"2500"` is $25 and `"500"` is $5. The budget is an argument of `sessions.create()`, with type `limit` and the figure nested under `max_list_cost`. In the Python SDK (beta):

```python
session = client.beta.sessions.create(
    agent=orchestrator.id,
    environment_id=env.id,
    budget={"type": "limit", "max_list_cost": {"amount": "1000", "currency": "USD"}},
)
```

Here `orchestrator` is the coordinator, the agent that delegates work. Give the session a budget like this whenever that coordinator has dynamic workflows on.